**More material than one request can hold**

Consider a review of a document collection so large that it cannot fit in a single Claude context window. The approach on Claude Platform is to break the collection into pieces and give each piece to a lower-cost model. This is called the orchestrator strategy. It and the advisor strategy are the two multimodel shapes Anthropic measured, and each is a narrower lever than prompt caching, so it suits this specific situation of exceeding the window.